Normal conversations in a fleet-dispatch copilot never get truncated, and its developer says so with confidence. Buried in an exception handler is a fallback that deletes the oldest turns and retries whenever a request is too long.

That fallback counts. Claude Haiku 5.5 has preserved thinking, so the Claude API invalidates `thinking` blocks that follow any change to messages already sent. A history audit covers every path that shortens, summarizes, reorders or rewrites those messages: sliding windows, keep-last-N, client-side summaries, "micro-compaction" of old tool results, media caps, and context-length recovery after an error.

Where the app summarizes, the developer should also note whether any turns are replayed verbatim after the summary, because that decides which fix recipe applies. The API's own threshold compaction and context editing never count as edits, since the check compares the conversation as the client sent it.